# Cloud environment and self-hosted sandbox compared: `bash` under async tools

Where a Claude Managed Agents session runs affects how shell commands behave once async tools are in use (beta, header `managed-agents-2026-04-01`). With async tools, the agent starts scripts, and each script does its outside work through calls.

## True in both places

Calls can execute simultaneously, including calls that modify the same files, yet the API never promises that a given pair will overlap. Async tools also leave the call time limits in place:

| Call | Time limit |
| --- | --- |
| `bash` | About 5 minutes |
| MCP tool | About 4 minutes (about 5 if the MCP server keeps streaming its response) |
| Other tools run by `EnvironmentWorker` or the session tool runner | 325 seconds in the latest SDK version |
| Custom tool call your code answers without either helper | No time limit of its own |

A call that becomes an MCP Task is the exception, with a different time limit.

## Cloud environment

A thread has one shell, and all of its scripts share it. If script A has a `bash` call running, the server can hold script B's `bash` call until A's ends. A call awaiting your confirmation doesn't occupy the shell, so calls made after it can run before it.

Sharing also means that state can leak. A directory change or an environment variable from one call may still apply in the next, even in another script. Because the shell can restart at any moment, neither is dependable. The first command below assumes an earlier `cd`; the second does not.

```bash
make test
```

```bash
cd /workspace/app && make test
```

## Self-hosted sandbox

Several `bash` calls can be open at the same time. Which shell runs each call is determined by the worker.